Twenty procedures, from reordering syrup to closing out the till, make up the operations manual of a coffee-shop franchise. The developer of its staff assistant worries that giving Claude all of them would fill the conversation before a barista asks anything.

Agent Skills on Claude Platform load in stages, which suits this case. When a session starts, just the metadata of each Skill, its name and description, is pre-loaded. Claude opens a Skill's main file, `SKILL.md`, only once that Skill becomes relevant, and it reads any additional files only as needed. A question about closing the till therefore brings in the closing Skill, while the syrup Skill stays unread.

Staged loading is no excuse for a bloated file, though. After Claude loads `SKILL.md`, each token in it competes with the conversation history and other context, so every procedure should still be brief.